**Q: My understanding is that the cloud-provisioning skill in the Elastic plugin for Claude handles network traffic filters as well as projects. Have I got that right?**

You have. The `cloud-provisioning` skill in the Elastic plugin for Claude provisions and operates Elastic Cloud infrastructure, and that work includes both areas. For Serverless projects, it can create them, connect to them, update them and delete them, across three project types: Elasticsearch, Observability and Security. For traffic filters, it manages them, including IP filters and AWS PrivateLink filters. A request to create a Serverless Observability project and a request to manage an IP traffic filter therefore both fall to this one skill.